Players of a chess-by-mail coaching service often reply days after their last move. The developer stores the last response identifier with each game and hopes to learn, whenever a player returns, whether the prompt shifted in the meantime.

Cache diagnostics in the Claude Messages API is not suited to gaps like that. It works by storing a fingerprint of each opted-in request, keyed by the response `id`, and looking it up when that `id` arrives as `diagnostics.previous_message_id`. Those fingerprints expire after a short period. Once too much time has passed, the typical result is `previous_message_not_found`, which is not evidence that the request changed. Run diagnostic comparisons between closely spaced requests instead. For the chess service, send two consecutive turns of a test game back to back, both including the `diagnostics` object, and inspect the second response.